Update Session Resource is the endpoint in the Claude API beta that updates one resource belonging to a session. Its HTTP method is POST, and its path is `/v1/sessions/{session_id}/resources/{resource_id}`. The path holds two parameters: `{session_id}` for the session and `{resource_id}` for the resource being updated. Get Session Resource (GET) and Delete Session Resource (DELETE) use this same path.

```
POST /v1/sessions/{session_id}/resources/{resource_id}
```